**Q: If I pick DocuSign for sending an offer letter with the job-post-builder skill, Claude should already have the candidate's name and email before it opens the browser, right?**

Right. The `gotchas.md` file for job-post-builder, part of Anthropic's small-business plugin, says that when the user chose DocuSign delivery in Phase 1, Claude should collect the candidate's full name and email address before Phase 6 begins. Phase 6 is where Claude opens DocuSign in Chrome. The details can be gathered in Phase 1 or at the end of Phase 5, and Claude is told never to enter the browser flow without both fields. The file's reason is that interrupting an open browser session to collect missing data disrupts the automation state and confuses the user.